Create a second or tenth `wag` credential in Claude Managed Agents and one value in the response stays the same: a URL like `https://identity.anthropic.com/issuers/iss_abcdefghijklmnopqrstuv`. It names your organization in each signed grant and isn't a page a browser can load. The MCP server's authorization server needs the complete URL, plus access for your agents, entered wherever its documentation or admin settings describe accepting workload authorization grants (Claude API beta, by request). The value is the `issuer` field inside `auth`.